**Porting an 8,000-token thinking budget to Claude Haiku 5.5**

*My Haiku 4.5 Messages API request has `"thinking": {"type": "enabled", "budget_tokens": 8000}`. Can I swap only the model name?*

No. Claude Haiku 5.5 answers any `thinking` value of the form `{"type": "enabled", "budget_tokens": N}` with a 400 error, so the field has to change along with the model. Use adaptive thinking and let `output_config.effort` set how much the model thinks:

```json
{
  "model": "claude-haiku-5-5",
  "max_tokens": 16000,
  "thinking": { "type": "adaptive" },
  "output_config": { "effort": "medium" },
  "messages": [{ "role": "user", "content": "..." }]
}
```

The `budget_tokens` key is gone from the request. Here `"medium"` is an example level, and effort is the value to adjust from now on.